**Practice problems: Claude Consumption Units**

A Claude Consumption Unit (CCU) is the invoicing unit for Claude Platform on AWS and Claude in Microsoft Foundry. These problems use the standard rates for Claude Sonnet 4.6: $3 per million input tokens and $15 per million output tokens.

**Problem 1.** A job uses 10 million input tokens and 2 million output tokens, with no discount. How many CCUs are metered?

*Answer.* Anthropic first rates usage in USD at the standard per-model, per-feature rates: $30 + $30 = $60. At $0.01 USD per CCU, the result is 6,000 CCUs.

**Problem 2.** Suppose the customer negotiated a 15 percent discount (an illustrative figure). What does each CCU cost now?

*Answer.* Each CCU still costs $0.01 USD. The discount is applied before conversion, so $60 becomes $51 and 5,100 CCUs are metered. One hundred CCUs always represent $1.00 USD of fees, calculated after discounts at the prices in the API section of claude.com/pricing#api.

**Problem 3.** The undiscounted job runs on Claude Platform on AWS with `inference_geo: "us"`. What changes?

*Answer.* That value applies a 1.1x multiplier for Claude 4.6 and later models, which includes Claude Sonnet 4.6. The fee is $66, or 6,600 CCUs. The default, `inference_geo: "global"`, keeps standard pricing and 6,000 CCUs.

**Problem 4.** The job from Problem 1 runs on Claude in Microsoft Foundry. Where can the team see the cost?

*Answer.* Azure Cost Management shows it, as part of an aggregated CCU amount.